Whether a write landed can't be read from a `503` in the Claude Tag API, which is in beta for Claude Enterprise organizations. A channel might be set up even though its setup request failed this way with no error code. For a `DELETE`, a `404` on the second try says the resource no longer exists, except that a credential may only have a new ID, so check that first. When adding a domain entry or a credential, the resend gives the answer: if the original was stored, it returns `domain_already_exists` or `credential_already_exists`.